Two people share infrastructure duties at a firm that summarizes construction-site daily logs. One of them administers the firm's Claude Platform organization; the other manages the cloud accounts. When the second clicked **Refresh** on a linked cloud account in Anthropic's Verification Portal, the organization didn't link, and this text appeared:

“The Claude Platform organization on this account is already managed under another Verification Portal profile”

He read it as a timing glitch and planned to retry the next day. Retrying isn't what this message calls for. It says that a different Verification Portal profile already manages the Claude Platform organization, and one way forward is to sign in as an admin of that organization. Here the admin was his colleague across the room, so she signed in with her own credentials. Had that sign-in not been possible, contacting Anthropic support was the other option.